A library network is adding a reading-recommendation chatbot to its catalog site. Before approving the model choice, the project lead asks the developer a simple question: how did Anthropic test this model for safety, and what did it decide about releasing it? The developer has been piecing together an answer from forum posts.

The document to hand over is the system card. For Claude Sonnet 5.6 (`claude-sonnet-5-6`), the system card records the safety evaluations and the deployment decisions for the model, which matches both halves of the lead's question. It is available at https://www.anthropic.com/document/claude-opus-5-6-sonnet-5-6-system-card.

The system card is separate from the announcement, which is the Claude Sonnet 5.6 launch post on anthropic.com (https://www.anthropic.com/claude-opus-5-6-and-sonnet-5-6). For questions about evaluations and deployment decisions, the developer should cite the system card in the project proposal.